**The `connection-change` event (Zoom Video SDK for Web)**

`connection-change` is the Zoom Video SDK for Web event for changes in connection state. The event-handling guide in the Zoom plugin, a partner-built Claude plugin in Anthropic's knowledge-work-plugins repository, marks it with the comment "REQUIRED". Its payload has two fields, `state` and `reason`. The `state` field takes one of four values: `'Connected'`, `'Reconnecting'`, `'Closed'` or `'Fail'`.

```javascript
// Connection state changes - REQUIRED
client.on('connection-change', (payload) => {
  const { state, reason } = payload;
});
```